Whichever choice a tester makes in Claude's sign-up prompt, a time-tracking app lands on an identical screen. The prompt belongs to sign-up from your connector (Signing in with Claude, beta), and its two options, **Continue with Claude** and **Use a different login**, should lead to different experiences. Three causes deserve checking, in this order:

1. The browser is logged in to the time tracker, so the server might skip to its permission screen for both options. Logging out and trying again settles this.
2. The app's authorization URL carries its own `idp_hint` value. Claude then doesn't add `idp_hint=claude`, and the developer should tell Anthropic support that the URL has its own value.
3. The server doesn't read the parameter, so the code that handles `idp_hint` needs inspection.